Nobody has touched the Claude helper module in a museum audio-guide script generator for a long time. It still imports old names, and its maintainer hopes to install the new major release of the Python client and leave the module alone.

That works only if the module avoids what was dropped. Version 1.x of the `anthropic` Python SDK removed long-deprecated API surface that 0.x still carried. The Text Completions API is one removal, and its traces are easy to find with a literal-string search:

```bash
rg -n -F -e "completions.create" -e "HUMAN_PROMPT" -e "AI_PROMPT" -e "max_tokens_to_sample"
```

The `LegacyAPIResponse` class is also gone, so imports and annotations that name it need attention. The maintainer excludes virtualenvs, `.git`, build output and vendored code from the search, keeps the hits as a checklist, and reruns the search after editing to verify the work.